Marcus lowered the passing bar for his code-review plugin's tests, yet the CI job still goes red, and one run shows a zero with no check results beneath it.

He is running `claude plugin eval`, the Claude Code command that scores a plugin against test cases, and stderr carries the warning "ended on an API error and scored 0 without grading". It means the API answered the last request of at least one run with an HTTP error, such as a rate limit or a plan usage limit. In Claude Code v2.1.299 and later, such a run scores 0 and has no results from its graders, the pass/fail checks on Claude's output.

Lowering `--threshold`, the score a case must reach, does not help. The command exits non-zero whatever the scores and the threshold are. Marcus needs to resolve the reported error and run the suite again.